**Getting 404 on `DELETE /v1/organizations/webhooks/{webhook_endpoint_id}` in the Claude API. URL looks right. Causes?**

Two causes are specific to this beta method, Delete Organization Webhook Endpoint, and both can occur with a correct URL.

1. The beta header is missing. Every request needs `anthropic-beta: webhooks-2026-10-07`, and one that lacks it gets `404` exactly as though the API didn't exist.
2. The feature isn't on for your organization. Anthropic enables organization webhook endpoints per organization, and requests return `404` until it has done so for yours.

Check the header first, because that is the one you can fix in your own code. Separately, note that organization webhook endpoints are not available to organizations with HIPAA readiness enabled.